An IT administrator at a small engineering office gets a request from a colleague to add a STAAD.Pro plugin to Claude. Before saying yes, he wants to know whether the company named as its maker really is that company.

The Claude marketplace listing for the OpenSTAAD MCP Server, a connector between Claude and Bentley STAAD.Pro, answers this in its developer tier field. The tier shown is "Verified." The listing explains the label: "Verified plugins come from developers whose identity Anthropic has verified." The developer in this case is Bentley Systems Inc., shown in the line "Made by Bentley Systems Inc."

So the administrator can tell his colleague that Anthropic has verified the identity of the plugin's developer. The label, as worded, concerns who the developer is.